Kwame is a platform engineer at a retailer with a large workforce on Claude Enterprise. His manager wants individual spending caps for hundreds of employees, and Kwame does not want to enter each one by hand.

The Admin API is what Claude Enterprise offers for this: Anthropic lists it as the way to set member limits at scale. A member limit is a spend limit on one person, one of three levels Claude Enterprise supports along with org and group limits. Anthropic covers the Admin API in the control portion of its webinar "Controlling Cost and Maximizing Value: Guidance for Enterprise Admins." It is distinct from the Analytics API, which the same webinar lists for usage and cost data, and the Compliance API, which it lists for audit logs.